**Token refresh for one customer returns `invalid_grant`. Relink immediately?**

Relinking is the remedy, but check two things first. In Claude Platform OAuth Linked billing (beta), when a customer's connection has a refresh token, you link them again if a refresh came back with `invalid_grant`, or if a failed refresh led you to stop refreshing that customer.

Before you do, rule out a suspension, and rule out a cause on your own side. Linking an active connection again means unlinking it and getting a new approval, and billing through the connection is stopped from the unlink until your new code exchange succeeds. Those checks come before you take on that gap.